A bill keyed twice in Xero produces two unpaid documents and no bank line, so a search of bank lines would not find it. For that reason Claude is instructed to compare Xero bills and invoices, looking for a shared contact and total within 5 days, where both are unpaid or one was paid inside that window. Zoho Books invoices and expenses get the same document-level treatment, while in QuickBooks the transaction list is scanned once split rows are grouped by transaction id. These ledger-specific instructions come from the month-end-prep skill in Anthropic's Small Business plugin.